**Auto mode rules on devices configured by the Enterprise Admin Console**

Suppose Claude Desktop on 3P devices take their configuration from the Enterprise Admin Console, and an administrator delivers custom Auto mode classifier rules through some other configuration source. Those devices will ignore them. The rules have to be entered in the admin console, under the `autoModeRules` key. On other devices, the same key goes wherever they normally receive their configuration.